**Q: Someone told me `low` effort makes Claude Opus 5.5 over 80% quicker with hardly any quality hit. Does that hold up?**

That blends results from different benchmarks. Anthropic compared Claude Opus 5.5 at `low` effort with its default, `medium`, on three task sets:

- **DRACO:** the typical task took 84% less time and the score fell 13.3 points (3 attempts per task).
- **HLE:** 30% less time, 3.4 points lower (3 attempts per task).
- **An internal set of physics problems:** 47% less time, 14.0 points lower (4 attempts per task).

The 84% speedup came with a double-digit accuracy loss, and the smallest accuracy loss came with the smallest speedup. Test both levels on your own tasks to see which pattern yours follows.